A customized `/design-handoff` skill in Claude Cowork, adapted from the generic version in the Design plugin, can be shared with teammates. It carries the team's component map, data fixtures and the wrapper page that prototypes sit in. With it, any designer on the team goes from spec to clickable build in the same way, and concept testing stops waiting on someone who knows how to wire frames by hand.